**Questions and answers: finding files and freeing space in Claude Desktop**

**Can I browse files in a remote or SSH Code session?**
Yes. Claude Desktop v1.12603.1 (2026-06-11) added the Files panel to remote and SSH sessions. It let you search the session's files and open them in the viewer. The file viewer received a Show in Files button in that release as well.

**Is there a keyboard way to step between search matches?**
In-app search gained Find Next and Find Previous keyboard shortcuts in v1.12603.1. This was a general change and was not listed as specific to Code or Cowork.

**Why does the Code model picker show the model I used last time?**
That release also added model-picker memory, which kept your most recent model choice.

**Why does Cowork's New project picker no longer start in Documents?**
Version 1.11187.4 (2026-06-05) changed the default. The folder picker moved from `~/Documents` to your Claude data folder, `~/Claude/Projects`.

**Cowork is using too much disk. Where is the cleanup command?**
Go to Help > Troubleshooting and select "Free Up Cowork Disk Space". The option was introduced in v1.11847.5 (2026-06-09).

**Does Cowork remove anything automatically?**
Starting with v1.11847.5, Cowork cleaned up caches and old temporary files without being asked whenever its workspace disk ran low.

**One of these features is missing on my computer. What should I check?**
Compare your Claude Desktop version with the three above. The folder default needs v1.11187.4, the disk cleanup needs v1.11847.5, and the remote Files panel, search shortcuts and picker memory need v1.12603.1.